Mapping every crypto transaction to accounting entries involves five separate jobs: providing a fallback for any account field, choosing `inventory_account` per asset or per wallet, setting income or expense from a transaction's tag, assigning fee, gain and loss accounts, and handling edge cases with narrow condition combinations. Each job has its own layer, named default, inventory, behavioral, fee/gain-loss and override respectively. This layered architecture of Tres Finance ERP rules is laid out in `tres-erp-rule-suggestions`, a skill of the TRES Finance plugin for Claude Code.